Four nurses and a clinic director have each met the same applicant on a panel, and their opinions differ. The director wonders whether the meeting to compare notes counts as part of interviewing or as a separate step. In the `recruiting-pipeline` skill of Anthropic's HR plugin, published in the anthropics/knowledge-work-plugins repository, the two are distinct stages with different key actions. The Interview stage covers on-site or panel interviews, and its key action is structured evaluation. The Debrief stage that follows is the team decision, and its key action is calibrating feedback. Under these definitions, the panel session was the Interview stage. The meeting that the director is about to schedule is the Debrief, where the five panelists calibrate their feedback and reach a decision as a team before any offer is extended.